**Upload desktop extension** is the option that starts an upload of an organization's Claude Desktop extension on Team and Enterprise plans. Go to **Organization settings > Connectors**, or **Organization settings > Plugins > Connectors**, and look at the **Allowed extensions** row. If **Upload desktop extension** appears there beside **Add desktop extensions**, select it. If it doesn't, select **Add**, then **Custom**, and then **Desktop**. Choose the `.mcpb` or `.dxt` file, and Claude shows **Extension uploaded.**